**Q: I labelled every "monthly" column in our dashboard as "last 30 days". That's right for all the products in the activity summaries, isn't it?**

Not for Claude Tag. In Get Activity Summaries (`GET /v1/organizations/analytics/summaries`, available on Claude Enterprise), `claude_tag_monthly_active_user_count`, the count of Slack users active in Claude Tag, uses a 28-day rolling window. By contrast, `office_agent_monthly_active_user_count` (Claude in Office) and `science_monthly_active_user_count` (Claude Science) use a 30-day rolling window. Another exception is `chat_cowork_unified_monthly_active_user_count`, which uses 28 days, or 30 days when the request filters by `rbac_group_id`. Label the Claude Tag column as 28 days, and keep the two-day difference in mind when you set it beside the Office and Science monthly figures.